**Q: Our Claude Code allowlist leaves out the usual default model and `enforceAvailableModels` is on. Default just becomes the first entry in my list, right?**

Usually, with two refinements. When `availableModels` excludes the default model for a member's account type, Default switches to the first listed model that this member can actually use, which may not be the first entry. There is also an exception: an excluded Opus 5.6 or Sonnet 5.6 default switches to version 5.5 instead, if your list permits that version.

Make sure `availableModels` keeps at least one model that every member can use. If it doesn't, then under the default prefix matching, a member who uses Default can end up running a model outside your list.